Even a tag key that is open to codes beyond its list excludes some of them: a value must be valid and must not be archived. claude.ai shows this open mode as **Any value**, and the Admin API reports it as `true`. The stricter mode, which confines projects to the values on the tag key's list, is shown as **Predefined values only** and reported as `false`. In the Claude Enterprise project tags beta, the field carrying this setting for each reporting category is `allow_any_value`.